**Planning note: deciding which calls leave the sandbox**

Our agent code runs in a `limited` cloud sandbox on Claude Managed Agents (beta), where network access is restricted. Several Claude API calls in it are being refused. This note records how we sorted them and what we ruled out.

*Question one: who owns the key?* A key owned by another organization shows up differently per call type. Vault and vault credential requests return 403 starting with `The organization that sent this request is not allowed from this sandbox.` Memory store, memory and memory version requests return 403 starting with `This credential's organization is not allowed from this sandbox or network.` File uploads and downloads return a 404 that states no cause. Any call in these groups that uses another organization's key goes on the move list.

*Question two: does the call change memory?* Other memory requests that make a change get a separate 403, beginning `Requests sent from a sandbox with restricted network access are not allowed to create, change or delete memory stores or memories.` Our nightly step that writes memories hit this one, so it moves too.

*Options rejected.* Adding hostnames to `allowed_hosts` was proposed first. It cannot help, because the Claude API is what produces these refusals. Switching the environment to `unrestricted` networking was proposed next and declined, since it would allow anything in the sandbox to leave.

*Decision.* Every call on the list runs from outside the sandbox, and the environment stays `limited`.